Which secrets are at risk once the machine running a self-hosted Agent Proxy for Claude Code may be exposed? Anything readable by that proxy. Credentials saved in bundles qualify, and so do those belonging to any connector that was added without a bundle. Sign-ins count too if sessions passed them through the proxy. All of these get new values in the "rotate credentials" step, which sits between cutting off the old proxy and setting up its replacement.